An underscore, a space or a special character makes a plugin agent's name invalid, and so does a leading or trailing hyphen, since the first and last characters must be alphanumeric. Valid names run from 3 to 50 characters and draw only on lowercase letters, numbers and hyphens, as in `name: code-reviewer`. These constraints are listed as Agent Naming Rules in `component-schemas.md`, a reference of the create-cowork-plugin skill in Anthropic's anthropics/knowledge-work-plugins repository.